**Which managed source wins for `sandbox.ripgrep` and `sandbox.credentials.awsPairs`**

When two managed settings sources both define `sandbox.ripgrep` or `sandbox.credentials.awsPairs`, Claude Code 2.1.257 and its September 1, 2026 change made the higher source's value apply in full, with nothing added from the lower one. An administrator who relied on values being combined across sources saw that stop for these two keys. The behavior applied under the setting `managedSourcesBehavior: "merge"`.